**Q: Claude keeps suggesting lovely gifts that cost more than I can spend. Should I just cross those out myself afterward?**

It's easier to set the budget upfront. Tell Claude your limit when you first describe who you're shopping for, and it will filter its suggestions accordingly. That keeps you from getting great ideas you can't actually use.

You can state the budget per recipient or per gift. "$50 per person" caps what you spend on each family member, while "$15-20 per item" sets a range for each individual present, which suits stocking stuffers. Add a line like either of those to your request alongside each person's age and interests.